**Q: Odd thing: in a remote session transcript from the Claude Compliance API, a user's message has a `text` block with nothing in it, marked `added_as_context: true`. So I guess everything the apps add to a message gets blanked out?**

No, only some of it. Claude's apps add certain notes for the assistant to a user's message without showing them to the user, and some of those notes are withheld from the transcript. A withheld note appears as an empty `text` block with `added_as_context: true`, which is what you saw. Other added text is returned in full.

This applies to transcripts from `GET /v1/compliance/apps/sessions/remote/{claude_remote_session_id}/messages`, where remote sessions are Cowork sessions running in Anthropic-managed cloud environments.